**Q: I heard Claude through Apple's Foundation Models framework has no prompt caching at all. Is that right? My app resends a long conversation every turn.**

That is a misreading. The Claude for Foundation Models Swift package (beta, for the OS 27 releases of iOS, macOS, visionOS and watchOS) does cache prompts, and it does so automatically, with nothing for you to switch on. What it lacks is control over that caching. You cannot configure the cache TTL, meaning how long cached content lives, and you cannot decide where cache breakpoints are placed in the prompt. Those settings have no representation in Apple's Foundation Models provider protocol, so the package does not expose them.